Four denies and one allow make up the whole bucket policy for a customer-held Enterprise Frontier Safeguards (EFS) S3 bucket in Anthropic's CloudFormation template. The allow lets S3 deliver inventory reports (`S3DeliversInventoryReports`). One deny protects slab versions from permanent deletion (`NobodyHardDeletesSlabVersions`), and two filter IAM roles named `anthropic-efs-*` (`OnlyThisStacksAnthropicRoles`, `NoAnthropicRoleUnderAPath`). The last deny turns away any request to the bucket or to an object in it when `aws:SecureTransport` is `"false"`; its Sid is `RequireTls`.